**I heard that Anthropic's AWS verification role can only read itself. Is access equally narrow when we link Google Cloud and Azure?**

Both grants reach further than the AWS one, and they differ from each other. For a Google Cloud project, the Verification Portal's setup gives Anthropic read-only access to the project's basic details and its IAM policy. For a Microsoft Azure subscription, it gives Anthropic the Reader role on the subscription. Reader can view the subscription's resources and settings, and it can also view some data such as logs. The AWS setup, by comparison, creates a role named `AnthropicVerification` whose only permission is to read its own definition.